**`APIStatusException` methods in the Anthropic PHP SDK**

`APIStatusException` gained four methods in version 1.5.0 of the Anthropic PHP SDK (2026-11-04): `getType()`, `getAPIMessage()`, `getErrorCode()` and `getDetails()`. That release also brought exception classes for HTTP statuses and for API error codes, plus error details types and new error type values.

```php
try {
    // a request made with the SDK
} catch (APIStatusException $e) {
    $type = $e->getType();
    $message = $e->getAPIMessage();
    $code = $e->getErrorCode();
    $details = $e->getDetails();
}
```